JWT (JSON Web Token) authentication is a required step for using the Zoom Video SDK UI Toolkit, the pre-built Zoom video interface for the web, and the token is generated on the server side. The `ui-toolkit/web` skill in the partner-built Zoom plugin for Claude lists it second in its path for newcomers, after the quick start. The skill also names JWT authentication as the thing to check when a session does not join, and calls it the "most common issue".